Three columns stay blank in a developer-productivity dashboard at an e-commerce company: terminal type, working folder and spend. The developer fills the dashboard from Claude Code session data and assumes he is reading the wrong fields.

Those fields are not there to read. The Compliance API's session endpoints for Claude Enterprise, local and remote alike, omit host and device metadata such as terminal type and workspace paths. They omit token usage and cost as well.

He has two other places to look. OpenTelemetry logging, available for Cowork and Claude Code, supplies both kinds of data, streamed to an OTLP collector that his company would run. If spend is the only column that matters, the Claude Enterprise Analytics API provides token usage and cost. For the terminal and folder columns, OpenTelemetry logging is the option that includes them.